**Parallel bash execution and how to slow it down**

Bash commands are among the tool calls that Claude's latest models can run in parallel, meaning several at the same time. That concurrency has a cost: it can even bottleneck the performance of the system running the commands. Because parallel execution is steerable through prompting, a developer can ask for one step at a time with this sample prompt:

```text
Execute operations sequentially with brief pauses between each step to ensure stability.
```

The line reduces how much parallel execution takes place.